Taking someone out of an organization through Anthropic's organization API means sending a DELETE request to `/v1/organizations/users/{user_id}`, with that person's ID filling the placeholder. One condition blocks it: an organization's only member cannot be removed, and trying to do so returns the error `cannot_remove_last_member`. The operation behind this request is Remove User.